Three hours into a Claude Code session on a data pipeline, Amara remembers that an error message about a missing column scrolled past much earlier. She needs its exact wording, and scrolling up through hundreds of lines is slow.

Claude Code 2.1.83 added search inside the transcript, the record of the session. Amara first presses `Ctrl+O` to enter transcript mode. There she presses `/` to start a search and types the column name. The `n` and `N` keys then step through the matches, so she can hop from one occurrence to another until she lands on the error she remembered. The `/` search key works in transcript mode, which is why `Ctrl+O` comes first.